"I already took the caption out of that message, so why is it still failing?" asks the developer of a translation agency's project assistant. The assistant hands long documents to a translation engine and passes the output to Claude later, with a caption naming the client. His workaround lifted the caption into a new message directly above.

The engine is an async tool on the Claude Messages API, and its output arrives as a late result: a `tool_result` sent after the call's earlier `status: "running"` result. The API merges consecutive `user` messages, so both layouts have the same order:

```text
Before:  user: [text, tool_result]
After:   user: [text]   user: [tool_result]
```

The caption still precedes the result, and the 400 `` `tool_result` blocks must come before other content `` returns. What changes the outcome is position: send the caption after the result, or leave it out.